**What counts as "live state" when auditing the `tools` array for preserved thinking?**

Anything that can make `tools` differ between request 1 and request 2 of one conversation. The usual inputs are connected MCP servers, plugins, permissions and feature flags. On Claude API models with preserved thinking, such as Claude Mythos 5.2, a `thinking` block's `signature` records the set of tools, so a plugin that lands on the second request is an edit that invalidates replayed reasoning.

There is a second source of drift: dynamic content rendered into descriptions or schemas. A diff of consecutive requests shows it like this:

```text
tools: lookup_order description changed at char 23: "...order by id." -> "...order by id. Today is 2026-09-02."
```

Order alone is harmless, since tools are compared as a name-keyed set.